**I'm a bit paranoid about this. My org pushes skills to us through claude.ai, and they show up in Claude Code. Could a skill's description be written to look like Claude Code's own internal markup?**

From v2.1.228 onward, Claude Code guards against that. It sanitizes the display text supplied by a skill synced from claude.ai, the description being one example. Control characters are removed from that text. For text that reaches Claude, such as the description, angle brackets are escaped as well, so the wording can't pose as Claude Code's internal formatting.

The version matters here: this sanitization needs Claude Code v2.1.228 or later, so update any installation older than that.